**`ANTHROPIC_AUTH_TOKEN` for CMEK Admin API calls**

`ANTHROPIC_AUTH_TOKEN` is the environment variable that holds the access token for the Admin API calls that create, validate, and attach a customer-managed encryption key (CMEK) on Claude Platform. The token needs the `org:admin` scope. `ANTHROPIC_API_KEY` should be unset alongside it, because the SDK and the `ant` CLI send the API key when both variables have values.

```bash
export ANTHROPIC_AUTH_TOKEN="<access-token>"
unset ANTHROPIC_API_KEY
```